**Q: When Claude proposes an edit in VS Code, I often like some parts and not others. I assumed it was all or nothing. Can I decide piece by piece?**

You can. The Claude Code VS Code extension lets you review a proposed edit one change at a time, and two commands act on whichever change your cursor is on:

- **Accept Change at Cursor** accepts that change.
- **Reject Change at Cursor** reverts that change.

Both commands require extension version 2.1.275 or later, and neither has a keyboard shortcut. To find the extension's commands by name, open the Command Palette with `Cmd+Shift+P` on Mac or `Ctrl+Shift+P` on Windows and Linux, then type "Claude Code". Put the cursor on the change you want to handle before running either command.